An import job at a music-lesson booking site crashes on rows with no workspace ID or no API key ID, and the developer is about to discard them as corrupt. They are valid rows from the legacy Usage and Cost API for Claude Console organizations, and each `null` has a defined meaning:

- `workspace_id` is `null` when usage or costs are attributed to the default workspace.
- `api_key_id` is `null` for API usage from the playground in the Claude Console, and from the legacy Anthropic Workbench that preceded it. That usage is not associated with any API key, so the field stays `null` even when results are grouped by that dimension.

Dropping these rows would understate the totals. The job can allow nulls in both columns and display them as "default workspace" and "playground".